A support lead is puzzled by a ticket. A customer has the company's Zoom App open in the main Zoom window and also sees it in the sidebar of a call, and asks whether that is a fault.

It is expected. The Zoom Apps SDK reference in the partner-built Zoom plugin, in Anthropic's knowledge-work-plugins repository, states that a Zoom App can have two instances running simultaneously. The first is the main client instance, whose running context (the value naming where the app is loaded) is `inMainClient`; it is always available. The second is the meeting instance, with running context `inMeeting`, which is created when the user opens the app in a meeting.

The customer is seeing both at once. If the two need to share data, the developers use `connect()` and `postMessage()` to sync them.